After a week of parallel work across three projects, Sofia's list of Claude Code background sessions is a jumble of vague names, abandoned experiments, and one important refactor she keeps losing track of.

Agent view, the research-preview screen opened with `claude agents`, has keys for tidying it:

| Key | Action |
| :- | :- |
| `Ctrl+S` | Switch grouping between state and directory |
| `Ctrl+T` | Pin or unpin the selected session |
| `Ctrl+R` | Rename the selected session |
| `Shift+↑` / `Shift+↓` | Reorder the selected session |
| `Ctrl+X` | Stop the session |

She groups by directory to separate the projects, pins the refactor, and renames the vague rows. For the experiments, one `Ctrl+X` stops a session, and a second `Ctrl+X` within two seconds deletes it from the list. `Esc` dismisses the confirmation without deleting. A deleted session's transcript stays on her machine, available through `claude --resume`.